# A conversation about lowering effort on a Claude API summarizer

**Priya:** The summarizer is our largest Claude API expense. I want to lower the effort setting, but we have nothing that scores a summary.

**Tomás:** Effort trades intelligence for cost, so we need evidence before we ship it. We can start with a cost-only sweep. It uses the usual matrix of settings with the pass-rate column removed, and for each task we put the outputs from every effort level side by side and read them ourselves.

**Priya:** Could another model call grade them?

**Tomás:** Only if nothing cheaper works, because a model-graded judge is more API spend to approve. Golden answers, a short rubric that one of us scores, or an automated check such as passing tests, valid JSON or required fields all come first. For summaries a rubric looks workable.

**Priya:** And a rubric gives us a real eval?

**Tomás:** A minimal one, which is the cheapest thing that clears a tradeoff. We take about 20-30 real requests from the logs, or write them, and freeze the set so each configuration sees the same inputs. The estimate is inputs × configs × baseline cost per task. Expect it to grow, since a sweep means several configurations with several trials apiece.

**Priya:** Meanwhile, should we add tool search, compaction and code execution?

**Tomás:** Look at our workload first. Our tool schemas are small, our loops are short and we compute nothing numeric. Tool search depends on large schemas, compaction and context editing on long loops, and code execution on numeric work. The worked example in Anthropic's cookbook rejected most levers for those reasons, and the ones that came closest on cost each lost a correct answer.